**`recordings` query in the Zoom GraphQL API**

`recordings(from: $from, to: $to, first: 50)` is the field that the partner-built Zoom plugin, in Anthropic's knowledge-work-plugins repository, uses to query recordings in the beta Zoom GraphQL API. It is nested under `user(id: $userId)`, and `$from` and `$to` are both typed `DateTime!`. Each recording node includes `totalSize` and `recordingFiles`.

```graphql
query GetRecordings($userId: ID!, $from: DateTime!, $to: DateTime!) {
  user(id: $userId) {
    recordings(from: $from, to: $to, first: 50) {
      edges {
        node {
          id
          topic
          startTime
          duration
          totalSize
          recordingFiles {
            id
            fileType
            fileSize
            downloadUrl
          }
        }
      }
    }
  }
}
```